Elena, a freelance web developer, finished a client contract and no longer wants the old commit-message helper showing up in Claude Code. She wrote it herself and has been searching the menus for an uninstall button.

A personal or project skill is removed by deleting its directory. A personal skill lives at `~/.claude/skills/<skill-name>/`, and a project skill lives at `.claude/skills/<skill-name>/`. If Elena's personal skill is named `client-commits`, she deletes `~/.claude/skills/client-commits/`.

Claude Code drops the skill from the `/skills` menu in the current session, because it watches those directories for changes, except in bare mode. Deleting the directory is separate from what the session has already read. Content that Claude Code loaded from the skill earlier follows the skill content lifecycle, and a loaded skill's content stays in context across turns.